On Sunday night, a financial adviser needs a short economic overview for Monday's staff meeting. Her colleagues will want to see what each statement rests on, and she has little time to assemble it by hand.

The FXMacroData plugin for Claude includes a slash command for this:

```
/macro-brief
```

Its function is to build a sourced macro brief, meaning a summary of macroeconomic conditions that carries its sources. The brief is drawn from two inputs: available releases and indicator history. That pairing suits a meeting overview, since it brings in published releases as well as the past record of the indicators. The word "available" is part of the command's description, so the adviser should read the result as built from the releases that are available. She gets the command by adding FXMacroData from the Claude marketplace.